A task budget, the Claude API's beta token allowance for one agentic turn (header `task-budgets-2026-03-13`), treats server-side compaction in two ways. Tokens that the current turn used before a compaction still count, so compaction is no reset. Tokens from before the turn are left out, even when a compaction at the start of the turn summarizes them. That exclusion has a limit today: it applies only to the budget carried across a server-side compaction, and earlier turns' history keeps counting while it remains in the context.